`go.opentelemetry.io/otel` heads the list of four OpenTelemetry imports used to print Anthropic Go SDK spans to the console. It supplies `otel.SetTracerProvider` and `otel.SetTextMapPropagator`. The `stdouttrace` package supplies the console exporter, `propagation` supplies `TraceContext{}`, and `go.opentelemetry.io/otel/sdk/trace`, imported under the alias `sdktrace`, supplies `NewTracerProvider` and `WithSyncer`.

```go
import (
    "go.opentelemetry.io/otel"
    "go.opentelemetry.io/otel/exporters/stdout/stdouttrace"
    "go.opentelemetry.io/otel/propagation"
    sdktrace "go.opentelemetry.io/otel/sdk/trace"
)
```